**`nest_asyncio` in the multi-document agents recipe**

`nest_asyncio` permits nested event loops, and the Claude Cookbook recipe "Multi-document agents" (Python and LlamaIndex, published March 2, 2024) applies it near the start of the notebook:

```python
import nest_asyncio

nest_asyncio.apply()
```

This step is only necessary in a Jupyter notebook. Jupyter keeps an event loop running behind the scenes, so starting a second loop to make async queries places one loop inside another. Such nesting is normally not allowed, and the recipe uses `nest_asyncio` to allow it for convenience.